"Only discuss bicycles we stock." A bike retailer's developer put that sentence in the system prompt of the shop's Claude chatbot and marked the output as restricted. Shoppers still type whatever they like, and the replies go straight to the page with nothing else checking them.

On Claude Platform, an offering is promptable when customers can both instruct Claude in their own words and get back whatever they ask for. It is non-promptable when the answer to one or both is no. A no counts only if the product enforces it, and a system prompt alone isn't enough. As built, the chatbot is promptable. To change that, the developer needs guardrails that make the offering non-promptable, so that the limit on instructions, output, or both is enforced by the product itself.